# The recommended prompt for moving memory from another AI service to Claude

A memory import into Claude starts outside Claude, with the user asking their current AI service to write out what it knows about them. Anthropic recommends a prompt designed to gather all of that context in one chat. Claude's import flow displays it beside the text box where the reply is pasted.

```
I'm moving to another service and need to export my data. List every memory you have stored about me, as well as any context you've learned about me from past conversations. Output everything in a single code block so I can easily copy it. Format each entry as: [date saved, if available] - memory content. Make sure to cover all of the following — preserve my words verbatim where possible: Instructions I've given you about how to respond (tone, format, style, 'always do X', 'never do Y'). Personal details: name, location, job, family, interests. Projects, goals, and recurring topics. Tools, languages, and frameworks I use. Preferences and corrections I've made to your behavior. Any other stored context not covered above. Do not summarize, group, or omit any entries. After the code block, confirm whether that is the complete set or if any remain.
```

The request covers stored memories and context learned from past conversations. The single code block makes the output easy to copy, and each entry carries its saved date when one is available. The closing confirmation tells the user whether entries remain.

The wording can be changed. A user may customize it to exclude sensitive information before importing. Where the current service can generate files, the user can also ask for a Markdown file of the memory as a copy for their records.

Imports are available on the web and Claude Desktop, but not currently for Enterprise organizations on the legacy memory experience.